**Q: I usually create Kubernetes Secrets by typing the value into the command. Is there a recommended way to load the connect token for a Claude Enterprise MCP tunnel?**

A: Yes. Paste it at a prompt that pipes it into `kubectl`. The connect token is the one an Owner creates on the tunnel's page in claude.ai, and any tunnel client that connects with it can receive any request for the tunnel. In bash or zsh, create a dedicated namespace first, then the Secret:

```bash
kubectl create namespace mcp-tunnel
(
  printf 'Connect token: '; read -rs TOKEN; echo
  [ -n "$TOKEN" ] && printf %s "$TOKEN" |
    kubectl -n mcp-tunnel create secret generic tunnel-connect \
      --from-file=connect-token=/dev/stdin
)
```

Success looks like `secret/tunnel-connect created`. If your install uses a name other than `mcp-tunnel`, substitute that name in both commands, because it also serves as the namespace.